**Can a stuck MCP tunnel rollout wait until Monday?**

*I pushed a Helm change to our Claude Enterprise MCP tunnel and the rollout never finished. The old pods are still handling traffic and nobody has complained. Kubernetes keeps them around, so this isn't urgent, is it?*

Treat it as urgent and fix it now. The old pods keep serving only up to the moment they restart, so working traffic today says little about the weekend.

Begin with the status of one of the new pods, since the fix depends on it. `Pending`, for example, calls for checking that the cluster has room for the pod a rollout adds, while `CrashLoopBackOff` calls for reading the previous logs of the `tunnel-client` and `mcp-proxy` containers.